**Q: When does the money actually leave our account for Claude Platform on AWS? Do we top up a balance first?**

There is no balance to top up. Claude Platform on AWS is paid in arrears only, also called postpaid, and it offers no prepaid credits. Your usage is metered to AWS Marketplace every hour, and invoices are issued monthly.

Claude in Microsoft Foundry follows the same model: hourly metering to the Azure Marketplace, monthly invoices, arrears only, and no prepaid credits.

Keep tax in mind when you forecast. On both platforms the metered usage, counted in Claude Consumption Units (CCUs) at $0.01 USD each, is pre-tax. AWS Marketplace handles tax for Claude Platform on AWS, and Azure Marketplace handles it for Claude in Microsoft Foundry.